# How to lock down plugin sources in Claude Code

The common lockdown lets plugins come from two marketplaces (plugin catalogs): the official one and your organization's own. All three keys below are managed settings.

**1. Allow the marketplace sources.** Put both in `strictKnownMarketplaces`. An entry for your own GitHub repository looks like this, and the official marketplace's source goes in the same list:

```json
{
  "strictKnownMarketplaces": [
    { "source": "github", "repo": "your-org/approved-plugins" }
  ]
}
```

A value of `[]` would block every source, even the official marketplace. The allowlist doesn't register marketplaces (`extraKnownMarketplaces` does that), and it doesn't filter the plugins inside an allowed one.

**2. Close the sideload paths.** The allowlist leaves `--plugin-dir` working, so add `disableSideloadFlags` to keep users from loading plugins out of a local directory or a URL. At startup it rejects:

* `--plugin-dir`, `--plugin-url`, and `--agents`
* the Agent SDK `plugins` option
* folders named in the `CLAUDE_CODE_PLUGIN_DIRS` variable

It also refuses plugin folders that an Agent SDK application adds mid-session through the `addPlugins` option.

**3. Optionally block user and project customizations.** `strictPluginOnlyCustomization` blocks skills, agents, hooks, and MCP servers that come from user and project sources, and it stops skills-directory plugins from loading. Use `true` for all four types, or an array drawn from `skills`, `agents`, `hooks`, and `mcp` for a subset. This key neither limits which plugins users install nor rejects the CLI flags that sideload plugins, agents, and MCP servers, which is why it pairs with the keys from steps 1 and 2.